Agents are forbidden by the QuickDesign project's CLAUDE.md from touching the live database, so removing a wrongly added brand from the Spy Brands ad library falls to the user. Following the QuickDesign skill, Claude takes the brand UUID from the `spy add` output and hands over `DELETE FROM spy_brand_ads WHERE brand_id = '<uuid>'; DELETE FROM spy_brands WHERE id = '<uuid>';`. The user executes it in the SQL Editor of Supabase Studio. This manual route applies until a `spy remove` command ships.